**True or false: five claims about dynamic workflows**

These statements test common assumptions about dynamic workflows on a self-hosted Claude Managed Agents server.

**1. "A person writes the workflow script."**
False. The agent writes it in order to take on a large task. The script starts many agents and combines their results, such as one agent for each of several hundred documents under review. The server runs it in the background as a workflow run.

**2. "The feature is in beta, and the product requires an access request."**
True. Dynamic workflows are in beta, and access to self-hosted Claude Managed Agents is requested from the Anthropic account team.

**3. "The script is sandboxed."**
False. The script is the only agent-written code that runs inside the server's process, and no sandbox surrounds its interpreter. The interpreter is what keeps the script away from files, the network, other programs, environment variables, credentials and other sessions.

**4. "A run that fails leaves rollback unaffected."**
False. After the first run, whether it succeeded or failed, releases that predate dynamic workflows can't start on the database. Returning to one of them takes a backup from before that run, and changes made since then are lost. Turning dynamic workflows off prevents a first run.

**5. "An error response can confirm that workflows are off."**
True. Attempt to create an agent with the following multiagent configuration:

```json
{ "type": "multiagent_20261001", "workflows": { "type": "enabled" } }
```

When the feature is off, the server returns status `400`, and the error includes the text `this server runs no workflows`.